Suppose a student mentioned a bar date earlier in a conversation and then starts setup. Claude is supposed to ask before using that date, because configuration may contain only what the student has typed or approved. The study profile starts fresh from the interview answers, and the student's personal Claude history, their other conversations and the CLAUDE.md in their home directory are left unread. These data-source rules are stated in the cold-start-interview skill of the law-student plugin, published in anthropics/claude-for-legal.